Effort is the parameter to adjust when Claude Fable 5.2 (`claude-fable-5-2`) should think more or less deeply. The model uses adaptive thinking, a mode in which it decides how much to think, and that mode can't be switched off. Effort steers the depth of that thinking. On the Claude API, the default effort for Claude Fable 5.2 is `high`.